The result object is built, the link checker on a documentation site has finished, and yet the agent never hears about it. The developer constructed the reply in Java and assumed that was enough.

Building the event does not deliver it. In Claude Managed Agents, a custom tool result (the output of a tool that the client runs itself) is added to `EventSendParams` and passed to `events().send`:

```java
client.beta().sessions().events().send(session.id(), EventSendParams.builder()
    .addEvent(BetaManagedAgentsUserCustomToolResultEventParams.builder()
        .customToolUseId("sevt_abc123") // the agent.custom_tool_use event's id
        .addTextContent("No broken links found.")
        .build())
    .build());
```

Both classes live in `com.anthropic.models.beta.sessions.events`. This send comes last in the sequence: the client first checks the event's `evaluated_permission` and confirms any `ask` before running the tool. A call evaluated as `deny` is never run and gets no send.